A stock photo marketplace is building an admin page for the guidance that accompanies Claude's keywording tools in Slack. The mockup has two buttons, "Add a line" and "Remove all."

Behind both sits the `instructions` field of a Claude Tag Bundle, a named set of access with optional instructions. An update through the Claude Tag API (beta, Claude Enterprise organizations only) replaces the whole text and never appends. "Add a line" therefore has to send the existing text together with the new line, within the rules for Bundle instructions. "Remove all" sends an empty string, which clears the instructions, as in this Python call:

```python
client = anthropic.Anthropic()

bundle = client.beta.organization.claude_tag.bundles.update(
    "capp_011CZkZjLP1cWxj5EtMmdgbq",
    instructions="",
)
```

Either change applies to every channel and workspace where the Bundle is attached, and only to sessions that start after the update.